A solo maintainer of an internal billing tool at a manufacturing company dreads security audits, because they end with a long list of risks and no guidance. Half the issues sit in her own code and half in libraries she imported, and she has little time to work out each fix.

Chainguard's Claude Marketplace listing describes a feature called "Fixes written for your code." After Mythos hunts for exploitable vulnerabilities in a live build of the application, Chainguard writes custom remediation recommendations for the reproducible ones. These cover first-party code, which is the code her company wrote, and open source dependencies, which are the libraries she pulled in. Chainguard presents the result as "a path to secure code, not a list of risks," so both halves of her problem would come back with recommendations specific to her billing tool.